**Troubleshooting: long conversations in Claude Code**

These entries cover problems tied to conversation length and to compaction, the step in which Claude Code condenses a conversation into a summary. Check the installed release first:

```bash
claude --version
```

**Symptom: in auto mode, every checked tool call is denied once the conversation gets long.**
Auto mode is the permission mode in which a safety classifier checks tool calls. With the server-side classifier, a conversation could outgrow the safety check, and blanket denials followed. Claude Code 2.1.302 (October 16, 2026) replaced that outcome: the oversized conversation is compacted instead. The improvement was reported for the server-side classifier specifically, so an installation older than 2.1.302 is the first thing to rule out there.

**Symptom: a notice reports an idle compaction that you did not want.**
Open `/config` and find the `Idle compaction` row, which arrived in 2.1.302. The row turns idle compaction off, and it also turns it back on. From that release onward, the notices shown after an idle compaction state how to disable it.

**Symptom: you want a model with a smaller context window, but the conversation is too long for it.**
Version 2.1.301 (October 15, 2026) improved this switch. When the conversation does not fit the new model, the previous model summarizes it first. The summarizing is done by the model you are leaving, not by the one you are moving to.